Marcus, a middle school science teacher, once built tiered handouts by hand and found mid-class that the exit question in his plan was worded differently from the one on a group's worksheet. He asks what prevents that when Claude builds the set.

Anthropic's k12-lesson-differentiation skill (GitHub repository anthropics/k12-teacher-skills) handles it with `differentiation.json`, a file written before any document exists. The file fixes what the set contains: the teacher plan and three tier documents, with every task, scaffold, answer space, vocabulary item and teacher note. It also fixes the exact wording of anything that appears in more than one document.

Because that wording is set in one place, the plan and the tiers cannot disagree. The skill's rule R6, which requires the same context and the same core tasks across tiers, therefore holds by construction, whichever way the documents are made.